In the traces of a Claude Sonnet 5.5 agent that repairs broken website themes, a developer notices that it pushes through tricky bugs on its own. A stronger model is available through the advisor tool (beta), but the agent seldom asks it anything.

When the executor, the model running the loop, rarely consults its advisor, one remedy is a system prompt that asks for consultations. Anthropic's guidance titled "Prompting for coding and agent tasks" has such prompts. After adding one, the developer measures the consult rate again.

That second measurement matters because the prompt may change nothing. On 20 SWE-bench Pro problems, Anthropic's suggested prompt made no clear difference for Claude Sonnet 5.5. If consultations stay rare, each request still carries about 1,000 prompt tokens for the tool's definition, and the advisor can't help on tasks where it goes unasked.